A game developer on Linux likes her current terminal and doesn't want to launch Claude Code from inside tmux. She would still like a second window that shows each parallel worker's output side by side.

Claude Code agent teams, which are experimental and need `CLAUDE_CODE_EXPERIMENTAL_AGENT_TEAMS=1`, have a setting for people on macOS, Linux or WSL who run outside tmux and iTerm2. She installs tmux, sets `teammateMode` to `"tmux"` in `~/.claude/settings.json`, and restarts Claude Code:

```json
{
  "teammateMode": "tmux"
}
```

The teammates' panes then open in a separate tmux session rather than in her own window. To watch them, she copies the command from the `View teammates` line at the Claude Code prompt and runs that command in a second terminal.